**Q: Which parts of a Claude Managed Agents agent can a single session replace, and is there a catch?**

Five fields can be overridden for one session while the agent itself stays unchanged: `model`, `system`, `tools`, `mcp_servers`, and `skills`.

The catch concerns `model`. In Claude Managed Agents (beta), a `model` override replaces the agent's `model` object in full, so the `effort` level stored on the agent is not carried into that session. When the session needs a specific effort level, put `effort` inside the override's own `model` object:

```json
{"id": "claude-opus-5-6", "effort": "high"}
```